Priya is building a meeting-prep agent in Python with the Claude Agent SDK. She wrote a function that loads the user's saved preferences and exposed it for the model to call, but she needs it to run on every message, and nothing guarantees that.

What she built is a tool. In the Claude Agent SDK, the model triggers a tool mid-turn, whenever it decides the call is useful. The mechanism that fits her need is a hook: a Python callback that the SDK itself triggers on fixed lifecycle events.

Priya moves the loading logic into a hook on `UserPromptSubmit`, which fires every time a user message is about to be sent to the model. Anthropic's Agent SDK workshop registers its memory hook this way:

```python
hooks = {"UserPromptSubmit": [memory_hook]}
```

Her company-search function stays a tool, because the model should decide when to search.